**Keyless Foundry direct sign-in**

Keyless sign-in is an option for the Foundry direct path of Claude for Microsoft 365, the Claude add-in for Excel, PowerPoint, Word, and Outlook. It lets each user authenticate to the organization's Microsoft Foundry resource with their own Microsoft Entra ID token in place of a shared resource key. The manifest contains no embedded key, and a user who connects through keyless sign-in has no key stored on their device.